**My support bot gets a new policy an hour into a conversation. How do I deliver the updated instructions without losing cache hits on everything before it?**

On Claude Opus 4.8, use a mid-conversation system message, launched on May 28, 2026. You add an entry with `role: "system"` to the `messages` array after a user turn:

```json
[
  {"role": "user", "content": "Can I return an opened item?"},
  {"role": "system", "content": "Returns are now accepted for 60 days."}
]
```

The feature was designed to preserve prompt cache hits when instructions change during a long-running session. It required no beta header. Placement rules applied to where such a message could appear, so check those rules rather than inserting system messages at arbitrary positions.